**We don't use Zod. All our function inputs are already described in JSON Schema. Are the Anthropic TypeScript SDK's tool helpers off the table for us?**

They're still an option. The tool helpers in the Anthropic TypeScript SDK, which create and run tools in the Messages API, accept either a Zod schema or a JSON Schema as the description of a tool's input.

Whichever format you pick, you run the tools with `client.beta.messages.toolRunner()`, a method in the SDK's `beta` namespace. The tool runner handles two jobs. It passes the inputs generated by the model you chose into the right tool, and it passes that tool's result back to the model. Your code supplies the schema and the tool's logic.